Total duration and silence are separate limits for a Claude API stream in the Anthropic Go SDK. Neither default 10-minute limit restricts how long a stream runs overall; to restrict that, pass the call a context with a timeout. Silence is handled by default: once a stream has begun, 5 minutes with no data makes it fail. The setting that adjusts the silence limit, on the client or on one request, is `option.WithStreamIdleTimeout()`, where `0` means no limit.

```go
// Overall bound: pass ctx to client.Messages.NewStreaming()
ctx, cancel := context.WithTimeout(context.Background(), 5*time.Minute)
defer cancel()
```